**Worked example: a session on payment logic with Verity by Codacy**

Verity by Codacy, a plugin in the Claude marketplace, is described in its listing as a pair programmer for coding agents. Suppose a developer asks an agent to change some payment code.

The plugin's hooks run at fixed points. SessionStart runs when the session starts, and UserPromptSubmit runs when the developer submits the prompt. PreToolUse runs before a tool call, and Stop runs when Claude finishes responding. If the conversation is compacted, PostCompact runs afterward. SessionEnd runs when the session ends.

For prior context, the memory component can browse and query the project knowledge graph at `.verity/memory/`. Its typed nodes and edges cover decisions, patterns, security constraints and gotchas, and memory can also extend the graph.

Payments, like authentication, are logic where the order of events matters. For such logic, the listing says, formal verification looks for the sequence that breaks the developer's rule, and a bug blocks only if Verity reproduces it on the real code. More generally, the listing says Verity works alongside the agent to catch logic errors, intent gaps and security flaws before the code reaches Git, then hands the fix back.

At the end, the developer explicitly asks to send the Verity team a comment about the plugin. That explicit request is the only condition under which the feedback component is to be used, and it delivers the comment verbatim.